A generated plot is easiest to judge next to the step that created it. The Claude API skill's hillclimb eval report supports this by drawing artifacts directly beneath the content of the transcript turn that produced or consumed them, whether plots or files the model wrote. Extended thinking from an assistant turn is handled differently and appears in a block that can be collapsed. In state schema v2, the two `Turn` fields responsible are `attachments` for artifacts and `thinking` for the reasoning text.